In January, a roofing contractor needs both a list of the subcontractors he paid and his quarterly estimate, and he asks which comes first. When the `tax-prep` skill in Anthropic's small-business plugin runs both modes, it tells Claude to do 1099 prep first, because that generates the action items with the earliest deadline. The quarterly estimate follows.

Claude is also told to say where the number came from. The skill's sample sentence is: "This estimate is built on closed books through June 30, not the raw register." It calls that sentence "what makes the chain worth running." Its example for Okonkwo Mechanical shows the same habit: "Q3 estimate: USD 7,240, due September 15. Built on USD 92,000 YTD net through the June close. Assumes a 22% bracket and sole proprietorship — confirm both with your accountant."